**Q: I assumed PDF Token Saver only handles one short article at a time. Is that right?**

No, that belief is too narrow. The listing for PDF Token Saver, a plugin in the Claude marketplace, names four kinds of material that it is meant for: papers, long reports with page numbers, several PDFs at once, and attached scans. Length is therefore part of its intended use, since long reports appear on the list, and so is working with more than one document in the same request. The scans are the one case the listing describes as attached, whereas the plugin's basic workflow is to paste a link to a PDF and ask Claude a question about it.